Two risks come with letting an outside organization's Claude credentials work inside a `limited` cloud sandbox in Claude Managed Agents (beta). Malicious sandbox code can send your data to that organization, and requests signed with its credentials fall outside the agent's budget, approvals, and tool settings. An outside organization allowed this way is a trusted organization. Its keys should still leave: relocate the Claude API calls that depend on them, then remove the keys from every location, vaults included.